A developer building a chess tournament organizer depends on a community-run pairing engine and wants an agent to clone that project, run its tests from the shell and look things up online. She has never opened the project's hidden folders.

One of them deserves a look first. When a Claude Managed Agents (beta) session mounts a GitHub repository in a cloud sandbox, any skills at `.claude/skills/<skill-name>/SKILL.md` are loaded at session start as agent instructions, with no review step. Session tools such as `bash` and `web_fetch`, the ones she plans to rely on, give those instructions real reach.

Because this project accepts outside contributions, she should review its `.claude/skills` directory, including any scripts the skills ship, before mounting it. The version to read is the branch or commit set in the resource's `checkout`, or the default branch if none is set.